Kwame maintains a Claude Code plugin for several teams, each with its own API address. His workaround has been telling everyone to edit a hard-coded URL after installing.

The plugin's `userConfig`, declared in `plugin.json`, can prompt for the address, and the plugin then refers to the saved value as `${user_config.KEY}`. Claude Code substitutes that reference in MCP server config, LSP server config, the `args` of exec-form hooks, and skill and agent content. With an option named `api_endpoint`, his MCP server reads it like this:

```json
{
  "mcpServers": {
    "team-api": {
      "command": "node",
      "args": ["${CLAUDE_PLUGIN_ROOT}/server.js"],
      "env": { "API_ENDPOINT": "${user_config.api_endpoint}" }
    }
  }
}
```

Skills and agents have one limit: only non-sensitive values are filled in there. If Kwame writes `${user_config.api_token}` in a skill and that option is marked `sensitive`, the text gets a placeholder rather than the token.